An architect's permit-tracking product still has rough edges, but last month's usage was strong. Her partner says it is too unfinished to move on, and she says one great month settles it.

Anthropic's Founder's Playbook supports neither argument. It says the MVP stage, the period of building and testing a minimum viable product, ends when there is genuine evidence of product-market fit, no matter how "finished" the product feels. That means a specific group of users returns to the product, pays for it, or tells others about it. Moving on to the Launch stage is ultimately a judgment that combines founder intuition with collected evidence. No single data point confirms product-market fit, because the pattern has to hold across multiple iteration cycles. The rough edges don't hold them back, and the strong month has to prove part of a lasting pattern.